**How GPLv3 handles its own future versions**

Anthropic's anthropics/skills repository on GitHub includes a file named THIRD_PARTY_NOTICES.md, which gives attribution for third-party software that may be contained in portions of the product. One listed component is FFmpeg 7.0.2, licensed under the GNU General Public License v3.0 (GPLv3, dated 29 June 2007), and so the file reproduces that license in full. Section 14 of the license, "Revised Versions of this License", explains what happens when the license text changes.

The Free Software Foundation may publish revised or new versions of the GNU General Public License from time to time, and each one receives a distinguishing version number. A new version will be "similar in spirit" to the present one, though its details may differ in order to address new problems or concerns.

Which versions a licensee may follow depends on what the program itself specifies. When a program names a numbered version "or any later version", the licensee can follow either the named version or any later one that the Foundation publishes. When a program names no version number, the licensee may choose any version the Foundation has ever published. A program can also specify that a proxy decides which future versions can be used. In that case the proxy's public statement accepting a version permanently authorizes licensees to choose that version for the program.

Section 14 ends with a protection for authors. A later version may give the licensee additional or different permissions, but the licensee's choice to follow it imposes no additional obligations on any author or copyright holder.